**When the init message is sent and what `tools` contains**

The init message in the Claude Agent SDK is emitted by Claude Code after the first-turn connection wait for servers passed in `options.mcpServers`. Its `tools` array holds the `mcp__` tools from two groups of Model Context Protocol (MCP) servers: those that have connected by then, and those with a cached tool list. Any other server that hasn't connected contributes nothing to the array. The same message reports each server's status as of that moment.